An online bookshop runs its storefront in PHP and a fast inventory worker in Rust. Its developer wants both to start agent tasks and is writing the setup script, assuming that a single package per language will do.

For these two languages, the Anthropic SDK is installed alongside a second package. Before working with Claude Managed Agents (beta), the PHP project adds the SDK together with Guzzle, constrained to `^7`, in one Composer command:

```bash
composer require "anthropic-ai/sdk" "guzzlehttp/guzzle:^7"
```

The Rust project takes two Cargo commands. The first adds the `anthropic` crate, and the second adds Tokio with the `macros` and `rt-multi-thread` features switched on:

```bash
cargo add anthropic
cargo add tokio --features macros,rt-multi-thread
```

The package names are not the same across the two ecosystems: Composer knows the SDK as `anthropic-ai/sdk`, whereas Cargo knows it simply as `anthropic`.